The doc-coauthoring skill in Anthropic's anthropics/skills repository, which has Claude co-write documents with a user section by section, gives advice on where to begin. When the document's structure is clear, Claude is to ask the user for a starting point and suggest whichever section has the most unknowns. For decision docs that is usually the core proposal, and for specs it is typically the technical approach. According to the skill, summary sections are best left for last.